**Getting new tests that follow the project's conventions**

An invoice file has thin coverage around partial refunds, and any new tests should look like the ones the team already wrote. The way to request this is to name both the code under test and an existing test directory in a prompt to Claude Code, the coding agent from Anthropic:

```
> add tests for @src/billing/invoice.ts — cover the edge cases around partial refunds. match the style of the existing tests in tests/billing/
```

Here `@src/billing/invoice.ts` is the target, and `tests/billing/` supplies the style reference.